A graduate student in public policy is looking for an example of an AI developer's model being put to work in social services. Binti, a technology company for child welfare agencies, is such a case. Binti integrated Claude into its own platform, and the Anthropic product it used is the Claude Platform. The goal of the integration is for social workers to make more informed decisions and spend less time on administrative work, leaving them able to focus on connecting with families.

The student can also cite how Anthropic classifies the work. Its customer case study lists Binti's industry as "Beneficial Deployments". It describes Anthropic's work with Binti as an important partnership in social services and places that partnership within the broader "AI for Good" initiative.